**Our busiest Claude project shows almost nothing in Spend by tag, and the totals don't tie to our invoice. Bug?**

Probably not. Claude Enterprise's Spend by tag report leaves out usage covered by seats, so a project used mostly on seats may show little or no spend even when people work in it heavily. A gap against the invoice is also possible by design. Amounts in the report are shown after your organization's discount but before credits, and they may not match what you're billed. Figures for past months can still change too, so a number you exported earlier may differ from what the page shows later.